# Troubleshooting: `skills/list` Returns Nothing or Omits a Skill

**Applies to:** clients of Model Context Protocol (MCP) servers that declare the Skills Extension, as designed in SEP-2640 (created 2026-04-23). A skill here is an Agent Skill, a directory with a `SKILL.md` of workflow instructions, identified by URI.

**Symptom.** A client calls `skills/list` and receives an empty result, or a result that lacks a skill the user knows the server provides.

**Likely cause.** This can be conforming behavior. The `skills/list` method enumerates the skills a server serves, yet a server whose catalog is large, generated, or otherwise unenumerable MAY answer with an empty or partial listing. Absence from the listing does not show that the skill is unavailable.

**Resolution.** If you have the skill's URI, call `skills/get`. It returns the entry for one skill by URI, and that includes skills the listing left out. You can rely on the method being present, because every server that declares the extension implements both `skills/list` and `skills/get`.

**Related symptom: directory listing is unavailable.** The extension defines three methods in total, and the third, `resources/directory/read`, is optional. A server may lack it while still conforming.

**Related symptom: caching attributes are missing from the listing.** Check the protocol version in use. In versions 2026-07-28 and later, `skills/list` results additionally carry the base protocol's list-caching attributes, which come from SEP-2549. The proposal ties those attributes to those versions.

**What to rule out.** A missing companion extension is not the explanation. The Skills Extension depends on the base MCP Resources primitive and nothing else.